Buying directly from Anthropic, or through Amazon Bedrock, Google Cloud or Microsoft Foundry, remains open to any business that wants Claude. Purchasing from a reseller partner is an additional route beside those, and it gives partners one more way of serving customers. Anthropic framed this as more choice for both groups when it introduced the reseller program for the Claude Partner Network.